Where does the agent learn its task when a Claude Managed Agents (beta) session starts with an outcome and no `user.message`? The `user.define_outcome` event includes a string for exactly that purpose, alongside the rubric used for grading. A value like "Build a DCF model for Costco in .xlsx" gives the agent its target with no extra message, although very general wording ("fixes the reported bug") still needs the bug report sent first. The field is `description`.